**I'd like to summarize the conversation at a point I pick, say after my agent finishes a phase of work. Can the Claude tool runner do that?**

Use compaction on demand. The tool runner, the beta SDK helper that executes Claude's tool calls, has a method that makes it compact before its next turn. Call it whenever you decide the time is right. The spelling depends on the language:

- Python: `compact_before_next_turn()`
- Ruby: `compact_before_next_turn`
- TypeScript, Java, PHP: `compactBeforeNextTurn()`
- C#, Go: `CompactBeforeNextTurn()`

The call requires a beta header. It also isn't possible while the runner's `context_management` parameter contains a `compact_20260112` entry, which is the setting for the other kind, compaction at a token threshold.